**Stopped my `claude remote-control` server. Restarting creates a fresh session. Any way to get the old one back?**

Yes, on Claude Code v2.1.200 or later there are two flags for this. `-c` (long form `--continue`) restores the session that the last Remote Control server in this directory started with, instead of creating a new one. `--session-id` restores one particular session by its ID.

```bash
claude remote-control --continue
claude remote-control --session-id <id>
```

Pick one, because the two flags can't be used together. Neither can be combined with `--spawn`, `--capacity`, or `--create-session-in-dir`. There's also a case where nothing remains to bring back: if the earlier server ran with `--no-create-session-in-dir`, Claude Code archived its sessions when you stopped it.